Two signature lines appear on checkpoints that the beta Access Transparency log serves from February 5, 2027, while checkpoints from before that date hold only an ECDSA signature. One of the two comes from ECDSA key `1dff5fe4`. The other is an ML-DSA-65 signature by a key that enters `log_keys`, in the Compliance API's `GET /v1/compliance/transparency_log/keys` response, after it starts signing. Anthropic publishes that second key with algorithm `ml_dsa_65`, SHA-256 fingerprint `acf4766bb0f726acbfadbd97c1234eaafdc2ff8442dbc7e56f4b8ac8528d336a` and key hash `acf4766b`.